# Decision guide: `@Suppress` or the baseline in the Anthropic Java SDK

When detekt reports a finding in the anthropics/anthropic-sdk-java repository, the README of the `anthropic-java-detekt-rules` module gives two ways to suppress it. The choice depends on whether the code is meant to stay as it is.

**The exemption is permanent and intentional.** Annotate the declaration itself, with the identifier of the rule in place of `RuleId`:

```kotlin
@Suppress("RuleId")
```

A reflection contract is the README's example of such a case. The benefit of the annotation is its location, since the reason for the exemption stays next to the code that it covers.

**The violation already existed and will be fixed later.** It belongs in the baseline, the files matching `config/detekt/baseline-*.xml`. The baseline is regenerated, so an entry is not typed in by hand. The script that produces these files is:

```bash
./scripts/detekt-baseline
```

The same script should be run whenever rule code in `anthropic-java-detekt-rules` has been edited, to regenerate the violations.

| Question | `@Suppress("RuleId")` | Baseline |
|---|---|---|
| What is it for? | Permanent, intentional exemptions | Pre-existing violations to fix later |
| Where does it live? | At the declaration | `config/detekt/baseline-*.xml` |
| How is it made? | Written in the code | Regenerated by `./scripts/detekt-baseline` |